**After unmarking in Python, will I see the key with a `None` value?**

*We've already stopped sending this end customer's requests with zero data retention (ZDR). I want to know what the printout should look like once their eligibility mark is gone.*

You send `None`, but the key itself drops out of the response. With the Anthropic Python SDK, call the beta method and pass the beta yourself, using your own user profile ID:

```python
client = anthropic.Anthropic()

profile = client.beta.user_profiles.update(
    "uprof_011CZkZCu8hGbp5mYRQgUmz9",
    policy_attestations={"efs_edc_20261119": None},
    betas=["platform-efs-attestation-2026-11-05"],
)

print(profile.policy_attestations)
```

The printed `policy_attestations` no longer shows `efs_edc_20261119`. You stopped the ZDR requests first, which is the right order, since this call doesn't stop them. One more check before running it: keep the mark if the customer has Enterprise Frontier Safeguards through you.